# Ticket closed as not possible: "raise the thinking budget on our Managed Agents agent"

**Request.** The research agent, which runs a Claude 4.5 model in Managed Agents, should get a larger thinking budget. The requester proposed copying this setting from our Messages API service:

```python
thinking={"type": "enabled", "budget_tokens": 16000}
```

**Finding.** That line is extended thinking, the legacy feature in which a developer chooses how many tokens Claude aims to reason with before answering. Setting such a budget is available only on the Messages API. Managed Agents does not expose extended thinking, so the agent has no place for `budget_tokens`.

**Is the agent thinking at all?** Yes. For Claude 4.5 models, Managed Agents enables manual, budget-based thinking without being asked. The size of that budget is fixed by the platform. We cannot increase it as this ticket requests, and a ticket asking to decrease it would get the same answer.

**What changes with another model?** The mode is tied to the generation of the agent's model. A model newer than Claude 4.5 gets adaptive thinking in Managed Agents, with no developer-set budget there either.

**What to use instead.** Effort, set on the agent's model, is the control that Managed Agents provides in place of a thinking budget. A follow-up ticket should be phrased in terms of effort.

**Note on the Messages API service.** The setting above can remain for now on models where extended thinking is listed, but the feature is deprecated and adaptive thinking is the recommended alternative. An upgrade of that service to Claude 4.7 or later would turn those requests into 400 errors.